Eight target models receive retry code for refusals during a migration: Claude Sonnet 5.5 and 5.6, Claude Opus 5, 5.5 and 5.6, and Claude Fable 5, 5.1 and 5.2. The retry goes through the SDK middleware, a fallback credit, or server-side fallback, which is typically `fallbacks: "default"`. Migrated code also tests for `stop_reason: "refusal"` before touching the response content, and any fallback logic based on earlier preview shapes is brought up to date. All of this is work done by the `claude-api` Agent Skill under `/claude-api migrate`.